**Why the Claude Code desktop app was redesigned around parallel sessions**

On April 14, 2026, Anthropic released a redesign of the Claude Code desktop app. Its stated purpose was to help developers run more Claude Code tasks at once. The release included a new sidebar for managing multiple sessions, a drag-and-drop layout for arranging the workspace, an integrated terminal and file editor, and performance and quality-of-life improvements.

Anthropic explained the redesign by pointing to a change in how people work with coding agents. For many developers, it argued, agentic work no longer means typing one prompt and waiting for the answer. A developer may start a refactor in one repository, a bug fix in another and a test-writing pass in a third. The developer checks each one as results come in, steers when something drifts, and reviews diffs before shipping. Anthropic summarized this as "many things in flight, and you in the orchestrator seat."

The sidebar is the part of the app that manages these parallel sessions. It gathers every active and recent session in one place, so a user can kick off work across several repositories and move between sessions as results arrive. To find and resume a session faster, the user can filter the list by status, by project or by environment, or can group the sidebar by project.

Finished work leaves the list without manual cleanup. When the pull request (PR) belonging to a session merges or closes, that session archives itself. Either outcome triggers the archiving, which keeps the sidebar focused on what is live.